**How unassigned usage moves, and which tag value it takes**

Unassigned usage from before December 15, 2026 (UTC), meaning usage with no project when it occurred, isn't fixed in place in Claude Platform's usage and cost reports (beta, header `analytics-usage-cost-2026-08-24`). A past month's split by project can be calculated again, and three moves are then possible: into a project for the first time, into a different project, or into the rows with no project. Moved usage takes the tag value that its new project had at the time the usage occurred, not the value the project has now.